Once a test file has reached storage, a developer testing a Claude connector's upload with curl still needs to see the tool run and return its result. That happens on resending the original `tools/call` request with its `id` moved from 1 to 2 and one new field placed next to `"name"` in `params`. The field carries back the value that the MCP server returned to the first call, and it is named `requestState`:

```json
"name": "save_to_folder",
"requestState": "..."
```

Uploads are part of `io.modelcontextprotocol/files`, an experimental MCP extension.